**`sessions_completed_total` (Claude Code self-hosted runner)**

`sessions_completed_total` is the Prometheus counter that the runner increments when a session ends cleanly. It belongs to Claude Code self-hosted environments, in public beta on Team and Enterprise plans. Three kinds of ending qualify:

- The session's child process exits on its own with code `0`.
- The session is archived or deleted while the child is still connected.
- The runner hands the slot back cleanly. This covers a release at the idle timeout, the retire time or the `--kill-session-after-min` limit; a startup timeout; and a server-side deassign that the poll loop noticed before the child exited.